A quick experiment looked harmless: connect the production AWS account of a farm-equipment diagnostics app to a throwaway Anthropic organization, try per-dealer attribution on Amazon Bedrock, then disconnect and redo it properly.

The undo step is the problem. With Claude Platform user profiles, which attribute requests to end customers, a cloud account or project gets linked to the organization holding the profiles, and you can't unlink an account or project yourself. The organization should be chosen carefully before anything is linked to it. If the app also serves dealers on the Claude API, the right one is the organization that serves them there.

A second check applies only to businesses that offer end customers zero data retention (ZDR). They should plan how to separate traffic with their Anthropic account team first, also before linking anything.